Tools can be added or removed partway through a conversation in the Claude beta Messages API, so the set in effect when a compacted range ends may differ from the request's `tools`. The server reports the additions and removals that bridge this difference on the `compaction` block, which summarizes previous context, and the caller should return those entries without edits when resending it. The `tool_addition` and `tool_removal` entries live in the block's optional `tool_changes` array.

```json
{
  "type": "compaction",
  "content": "SUMMARY_FROM_EARLIER_RESPONSE",
  "tool_changes": [
    {
      "type": "tool_addition",
      "tool": {"type": "mcp_toolset_reference", "server_name": "docs"}
    }
  ]
}
```